Does the application need the individual events, or only the finished message? That question settles how C# code obtains the final `Message` from a Claude API stream. If the events matter, the C# SDK collects them into a `MessageContentAggregator` during the loop through `.CollectAsync(aggregator)`, and `aggregator.Message()` supplies the result afterward. If they do not, `await client.Messages.CreateStreaming(parameters).Aggregate()` is enough. Applying both to one stream means two passes, and every pass is a separate request, so the code picks either `.CollectAsync(aggregator)` or `.Aggregate()`.